**Q: I've been using Claude Artifacts for a while, and I remember that you had to have a Claude account matching the exact address an invite was sent to. Did I get that right?**

Yes, that was the rule before December 10, 2026. Until that change to Claude Artifacts invites, accepting an invite to an artifact required a Claude account registered with the invited email address, so an account under a different address couldn't take it.

Since the change, an invitee can accept with an existing Claude account by opening the invite while signed in to it, even if the invite went to an address they don't use with Claude. The newer behavior covers artifacts whose owner is on a Pro, Max, or Ultra plan, and company domain restrictions still hold.